**Extension identifier under SEP-3392**

An extension identifier is the value that Model Context Protocol peers advertise for an extension. SEP-3392 (Extension Lifecycle, created 2026-09-25) fixes it when the extension is created, and it does not change when the extension's stage changes, for example from Beta to Stable. This replaced the SEP-2133 rule that every breaking change MUST use a new identifier. Alongside it, an extension specification MUST state which protocol revisions each of its revisions applies to.